An auction house has cut off a breached connection between Claude and its catalog and bidding servers. Its engineer's home-made checklist ends at "turn it off," with nothing about what an intruder might have taken or done.

For a compromised MCP tunnel in Claude Enterprise, reporting and investigating takes three steps:

1. Contact your Anthropic account team, and report any revoke that failed.
2. For each server that the tunnel routes to, rotate the OAuth tokens and secrets that it issued. Any authorization server is included.
3. Review the logs saved from the tunnel stack, together with your MCP servers' logs, for unrecognized activity.

The investigation matters because an intruder who holds the connect token and a certificate's private key can run a proxy that Anthropic trusts and read the organization's requests.